A build engineer named Tomás is writing the setup script for a Python agent project and wonders whether he needs an extra step to put the Claude Code command-line tool on each machine. With the Claude Agent SDK for Python he does not. The `claude-agent-sdk` package bundles the Claude Code CLI and uses that bundled copy by default, so no separate installation is required.

Later his team decides that it prefers a system-wide installation or one specific version. There are two options for that. He can install Claude Code separately:

```bash
curl -fsSL https://claude.ai/install.sh | bash
```

He can also give the SDK a custom path through `ClaudeAgentOptions`, the object that holds its settings:

```python
from claude_agent_sdk import ClaudeAgentOptions

options = ClaudeAgentOptions(cli_path="/path/to/claude")
```